Creating an incident, adding activity to an incident and getting the current on-call users are three tasks with named tools in a Grafana plugin for Claude. The tool for the first task is `create_incident`, the second is `add_activity_to_incident`, and the third is `get_current_oncall_users`. They appear in the tool list of the Grafana MCP Server, which the Claude marketplace on claude.com lists as giving access to Grafana dashboards, datasources, alerting, and more.